The maker of a greeting-card generator wants customers to watch a poem appear live, then needs the complete tool arguments to create the file. She assumes that showing live text forces her to stitch the pieces together herself.

On the Claude API, reacting to streamed tool input fragments and assembling them are separate concerns. A client can do something with each fragment on arrival, such as print it, and let the SDK's accumulator helper build the full input. In the Anthropic Python SDK, inside a `with client.messages.stream(...) as stream:` block whose tool sets `eager_input_streaming` to `True` for fine-grained tool streaming:

```python
for event in stream:
    if event.type == "input_json":
        print(event.partial_json, end="", flush=True)
final_message = stream.get_final_message()
```

The loop only displays. The assembled input is then available as `block.input` on each `tool_use` block in `final_message.content`.